`blockReadsOutsideWorkingDirectories`, set to `true` in Claude Desktop on 3P, stops Claude from sending a managed MCP server any file that lies outside the session's folders. Without that setting, Claude Desktop 19.56994.0 or later lets Claude send such a file from a Code session on the device. Claude asks the user about each of these files, with one exception: bypass permissions mode, where it doesn't ask.